A cloud computing instructor is preparing a lesson on AI services, and a student has asked a question ahead of class: is there a way to build on Claude in which Amazon alone handles the data?

Claude on Amazon Bedrock is that arrangement. In Anthropic's description, it is Claude served by AWS, and because AWS does the serving, AWS stays the sole data processor, meaning the only party that processes the data.

Anthropic names three cases where this matters: regulated industries, strict data residency (requirements on where data is kept), and VPC-isolated workloads (workloads confined to a virtual private cloud). The instructor can give the student the product name, the reason, and those three cases. Claude on Amazon Bedrock is one of the four paths covered in Anthropic's webinar "Enterprise Transformation with Claude on AWS: Paths to Production".